After sending a few thousand product descriptions to Claude for translation, a catalog engineer pairs the first result with the first product, the second with the second, and so on. Some translations end up attached to the wrong items.

The Message Batches API may give results out of request order, so matching by position is unreliable. The field that solves this is `custom_id`, an ID that the developer supplies for each request sent to `POST /v1/messages/batches`. She should use it to match every result to its request.

A `custom_id` must be unique within the Message Batch, be 1 to 64 characters long, and match `^[a-zA-Z0-9_-]{1,64}$`. That pattern allows letters, digits, underscores and hyphens only. An ID like `sku_4471-fr` is valid, while `sku 4471/fr` is not, because it contains a space and a slash.